**The session `budget` and paused workflow runs**

The session's `budget` in Claude Managed Agents (beta) pauses open workflow runs when it's reached, and raising or removing it resumes the runs it paused. A workflow run is an execution of a program that an agent writes to run many agents. Runs that an interrupt also paused are the exception and don't resume this way. Your reason for the change makes no difference: lifting the budget just to send a `user.message` that stops the runs resumes them too.